# Two Jest tests that pin down error handling in the Anthropic TypeScript SDK

Two errors in `@anthropic-ai/sdk` arise without a failed connection or an error response, and they fall on opposite sides of an `Anthropic.APIError` check. The SDK supports Jest 28 or greater with the `"node"` environment (`"jsdom"` is not supported), so both cases can be written as tests.

```typescript
import Anthropic from "@anthropic-ai/sdk";

const client = new Anthropic();

async function capture(run: () => Promise<unknown>) {
  try {
    await run();
  } catch (err) {
    return err;
  }
}

function ask(maxTokens: number, signal?: AbortSignal) {
  return client.messages.create(
    {
      max_tokens: maxTokens,
      messages: [{ role: "user", content: "Hello, Claude" }],
      model: "claude-opus-5-6"
    },
    { signal }
  );
}

test("an abort counts as APIError", async () => {
  const controller = new AbortController();
  const pending = capture(() => ask(1024, controller.signal));
  controller.abort();
  expect(await pending).toBeInstanceOf(Anthropic.APIError);
});

test("a refused long request does not", async () => {
  const err = await capture(() => ask(32000));
  expect(err).toBeDefined();
  expect(err).not.toBeInstanceOf(Anthropic.APIError);
});
```

The first test cancels through the `signal` request option, which takes an `AbortSignal`. The result is `APIUserAbortError`, and the `APIError` check matches it just as it matches failed connections and 4xx or 5xx responses. Calling `abort()` on a `client.messages.stream()` stream yields the same error.

The second test exceeds 21,333 for `max_tokens` on a non-streaming request. The SDK declines to send it and throws `AnthropicError`, its signal that the SDK itself failed. Because that class is the parent of `APIError`, the check does not match.

One fixture detail can break the second test. Setting `timeout` turns the long-request check off, whether through `new Anthropic({ timeout: 60 * 1000 })` on the client or `{ timeout: 120 * 1000 }` on the call. The client under test must therefore leave `timeout` unset and keep its 10-minute default.